Invalid thinking blocks are what an application gets when it edits an earlier turn, such as a tool result, on Claude Fable 5.2, Claude Opus 5.5, Claude Sonnet 5.5, Claude Haiku 5.5 or another model with preserved thinking. The blocks that come after the edit are affected, and the request may be rejected with a 400 error. Condensing search results longer than 2,000 characters to one line at task boundaries is such an edit. Anthropic calls that technique the prune and warns against it on these models.